**The Zoom plugin's Linux transcription pattern is meant for basic speech-to-text on session audio, right?**

Yes. The Linux transcription example in the Video SDK skill of the partner-built Zoom plugin, found in Anthropic's knowledge-work-plugins GitHub repository, says: "Use this pattern when you need a simple speech-to-text pipeline on top of captured session audio." The pattern in question captures raw audio per user (if supported) and passes it to automatic speech recognition (ASR), with an optional step that sends the results back via chat or an external UI. A developer who has captured audio from a Zoom Video SDK session and wants it turned into text is in the situation that the example recommends the pattern for.